**Q: Can a sandboxed command in Claude Code use a credential file without reading the real secret?**

On Linux and WSL it can, through `mode: "mask"`, which Claude Code 2.1.221 added for sandbox credential files. Sandboxed commands read a sentinel copy, a stand-in for the real content. The sentinel can cover the whole file or just the spans captured by an `extract` regex. The sandbox proxy then substitutes the real value on egress, as traffic leaves the sandbox. macOS behaves differently: there, file masking falls back to `deny`.